**New to Claude for Government here. Does the way I write my prompts or share documents affect how quickly I use up my allowance?**

Yes, and three habits help. First, paste only the paragraphs Claude needs to see, not the entire text. Second, when you attach a long file, tell Claude which section of it to read.

Third, put your requirements into the opening message: what you want, who it's for, and how long it should be. For example, ask for a one-page summary of the attached report's budget section, written for your team lead. A complete first message spares you rounds of back and forth, each of which would draw on your allowance.